A chief information security officer (CISO) is deciding whether to let an automated system act on its own conclusions, and he worries about what one wrong answer would cost. Kai, the cybersecurity startup that uses Claude as its analysis layer, treated model selection as critical for the same reason.

According to the Kai case study on claude.com, a single model error at Kai's scale does not stay contained. It propagates through the pipeline, leaving a real vulnerability unremediated or an asset misattributed. Kai co-founder and CTO Damiano Bolzoni added that the bar was commercial as much as technical. "The CISOs we spoke with were not going to act autonomously on findings from a system that could not function at the level of their best analysts," he said.